The right amount of effort, in Claude Chat and Cowork, is the effort setting that matches what a task demands. Two signs confirm it. The task is completed successfully in one or a few turns, without needing many follow-ups, and Claude's response time feels proportional to the task.